**An engineer remembers using Claude Code last spring, but nothing is listed for it**

*My date filter covers the period. Am I querying wrong?*

Check when capture started for your organization. The Claude Enterprise Compliance API's local session list, `GET /v1/compliance/apps/sessions/local`, covers sessions on users' machines and includes only those with at least one captured call. A session that ended before capture started has none, so no filter will surface it. A session already running at that point is listed, with `created_at` set to its first captured call.

Being listed doesn't guarantee a fully readable transcript either. Some messages in a listed session can be marked as unavailable, for example because Anthropic's data-handling policies withhold their content.